# Code review: policy and version pinning for Claude Code in a dev container

The pull request aims to enforce team policy and make builds reproducible.

```dockerfile
RUN mkdir -p /etc/claude-code
COPY managed-settings.json /etc/claude-code/managed-settings.json
```

```json
"features": {
  "ghcr.io/anthropics/devcontainer-features/claude-code:1.0": {}
},
"mounts": [
  "source=claude-code-config,target=/home/node/.claude,type=volume"
],
"containerEnv": { "CLAUDE_CONFIG_DIR": "/home/node/.claude" },
"containerEnv": { "CLAUDE_CODE_DISABLE_NONESSENTIAL_TRAFFIC": "1" }
```

**Managed settings path: correct.** On Linux, Claude Code reads `/etc/claude-code/managed-settings.json` and gives it the highest precedence in the settings hierarchy. Since all engineers run the same image and configuration, the container is a convenient place for policy.

**Enforcement: has a gap.** The Dockerfile is in the repository, so anyone with write access can edit or delete those two lines. Server-managed settings keep the policy out of the repository.

**Version: not pinned.** The Claude Code Dev Container Feature always installs the latest release. Drop it, install with `npm install -g @anthropic-ai/claude-code@X.Y.Z` in the Dockerfile, and set `DISABLE_AUTOUPDATER` to `1` to stop auto-updates after install.

**Duplicate `containerEnv`: merge.** The volume at `~/.claude` and the matching `CLAUDE_CONFIG_DIR` preserve authentication and settings across rebuilds, provided `remoteUser` is `node`; otherwise replace `/home/node` with that user's home directory. The variable belongs in the existing object, which applies to every Claude Code session in the container:

```json
"containerEnv": {
  "CLAUDE_CONFIG_DIR": "/home/node/.claude",
  "CLAUDE_CODE_DISABLE_NONESSENTIAL_TRAFFIC": "1",
  "DISABLE_AUTOUPDATER": "1"
}
```

**Side effect to confirm.** `CLAUDE_CODE_DISABLE_NONESSENTIAL_TRAFFIC` opts out of telemetry and error reporting, but it also turns off feature-flag evaluation. Remote Control and other features that need feature-flag fetching will be unavailable in this container.